The owner of a golf course wants the tee-time chatbot to know whether rain is coming. A Rust developer has written a `GetWeather` struct with a `city: String` field, deriving `serde::Deserialize` and `schemars::JsonSchema`, but requests to Claude never mention it.

The struct has to become a tool, and the tool has to join the request. In the Anthropic Rust SDK (beta, with the `schemars` feature on), that looks like this:

```rust
let tool = Tool::for_type::<GetWeather>("get_weather").description("Get the weather in a city");
let mut params = MessageCreateParams::builder()
    .model(Model::ClaudeOpus5_6)
    .max_tokens(1024)
    .add_tool(tool)
    .messages([question])
    .build();
```

Each piece has its own place. The input type goes in the angle brackets of `Tool::for_type`, and the tool's name, `"get_weather"`, is the argument in parentheses. `.description(...)` sets the description, and `.add_tool(tool)` on the parameter builder includes the tool in the request.